A program manager at an 800-person manufacturer wants to know whether he can give everyone Claude Design on day one. He can, as there are no strict limits on how many users are onboarded at once, but Anthropic recommends four phases for quality and adoption.

1. Between 2 and 4 trusted designers and design leads create and validate the design system, including product templates, and review output for brand consistency before proceeding.
2. The full design team builds familiarity and stress-tests the design system on real projects, refining it if needed.
3. Product managers, UX researchers, and adjacent functions join for faster prototyping.
4. The entire organization, or specific departments, gets access.

On Enterprise plans, he can phase access to standalone Claude Design through custom roles with the Design capability (under Artifacts).